**Claude for Desktop sees my MCP server and Claude tries to use its tools, but the calls fail with no explanation. Ideas?**

For tool calls that fail silently, start with the logs and check them for errors. Claude for Desktop stores them in `~/Library/Logs/Claude` on macOS or `~/.config/Claude/logs/` on Linux, and the `mcp-server-SERVERNAME.log` file has your server's stderr output.

Next, verify that the server builds and runs without errors. For the Kotlin version of the MCP weather tutorial server, you can run it directly with `./gradlew run`.

Finally, try restarting Claude for Desktop. Quit the application fully (Cmd+Q on macOS, for example), because closing its window doesn't shut it down.